Who holds a seat in a SCIM-provisioned Claude Enterprise organization, at which seat tier, and with which seat role (Custom, User, Admin or Owner) is kept in a record that an admin can refresh on demand. Refreshing it can change whether people are able to log in to Claude. When starting a manual sync and choosing among members, groups, or both, the option that updates this record is member sync.